A technician setting up a kiosk assistant for a hardware rental shop has just received temporary AWS credentials. Nothing is installed on the jump host except cURL, and she wants proof that Claude answers from there.

One signed command reaches Claude in Amazon Bedrock, which serves the Messages API on the `bedrock-mantle` endpoint:

```bash
curl https://bedrock-mantle.us-east-1.api.aws/anthropic/v1/messages \
  --aws-sigv4 "aws:amz:us-east-1:bedrock-mantle" \
  -u "$AWS_ACCESS_KEY_ID:$AWS_SECRET_ACCESS_KEY" \
  -H "x-amz-security-token: $AWS_SESSION_TOKEN" \
  -H "content-type: application/json" \
  -H "anthropic-version: 2026-10-21" \
  -d '{
    "model": "anthropic.claude-opus-5-5",
    "max_tokens": 1024,
    "messages": [{"role": "user", "content": "Hello, Claude"}]
  }'
```

The region `us-east-1` appears twice, once in the hostname and once in the `--aws-sigv4` value. The `--aws-sigv4` option, the `-u` option and the `x-amz-security-token` header are the request-signing parts. The body names Claude Opus 5.5 as `anthropic.claude-opus-5-5`, and the AWS account needs Amazon Bedrock model access enabled for that model.